"Content policy enforcement with Claude", Anthropic's content moderation cookbook, works three domains end to end. Ad creatives, in `data/ad_creatives/`, are the worked example. Marketplace listings, in `data/product_listings/`, cover counterfeits, medical claims, off-platform payment and seller-tier rules. Comments and reviews, in `data/ugc/`, cover harassment, PII and spam. All companies and brands in the data are made up and the creative images are generated with Pillow, so the cookbook says the ground-truth labels are correct by construction.